Claude Code carried out the as-tool example run in anthropics/single-agent-loop-kit, dated 2026-10-09, working from the kit's runbook prompt. One thing differed from that prompt: the person asked for a single change, calling the `diagnostics` subagent as a tool (step 4), in place of the returns fold, which was the change made in the first example run. During the work, Claude Code did not see `ANSWER-KEY.md`, `single_loop/` or the first example run.